**Isn't every error I see printed by Claude Code itself? What about "Claude Code process exited with code N"?**

No. That message is a wrapper and IDE error, which the program that launches Claude Code prints rather than Claude Code itself. These four messages are all in that category:

- `Claude Code process exited with code N`
- `Subprocess initialization did not complete within 60000ms`
- `Claude Code didn't finish starting in time`
- `The connection to Claude Code ended before this message completed`

The distinction matters for scope. Claude Code's other runtime errors and recovery commands apply across the CLI, the Desktop app, and cloud sessions, because all three wrap the same Claude Code CLI. Wrapper and IDE errors are the exception, since they come from the launching program.